It is the last hour of Kofi's on-call week at a fintech startup, and he is staring at Claude Cowork's chat bar, unsure how to ask for a write-up the next engineer can use. A vague request like "summarize my week" leaves too much unsaid.

This prompt, copied into Claude Cowork, spells out the whole job:

```
Write the on-call handoff for my shift. Cover pages and incident channels from the last 7 days, CS escalations from #support-escalations, and production deploys. For each, note status (resolved, monitoring, still open), the one-line cause if known, and what the next on-call should watch. Write it to the on-call folder and post it to #oncall.
```

CS stands for customer support. The prompt works with or without the Engineering plugin.